Jumps of more than 160,000 tokens in a single turn, next to steps of roughly 2,000 to 2,500 tokens, show where an unmanaged agent's context goes. The small steps came from recording notes. The big ones, 1,058 to 166,043 and later 168,242 to 332,821, each followed four file reads. Large tool results were therefore the cause of the fast growth in the baseline run, the one without context management, of the Claude Cookbook's March 20, 2026 context engineering notebook.